**What made Claude a fit for AES's multi-agent setup?**

Anthropic's case study on the energy company AES points to two things. The first was Claude's ability to follow instructions precisely, which the case study calls essential for AES's multi-agent framework, a safety audit system in which several AI agents each handle part of the work. The second was Claude's support for higher API call volumes, which enabled better synchronization of the agent system. AES runs these agents with Claude on Google Cloud to automate its internal safety audits.